**Checking granted scopes and the client ID in the MCP Inspector web client**

After signing in to a remote MCP (Model Context Protocol) server through the MCP Inspector's web client, a developer often needs to confirm which scopes the authorization server actually granted, which client ID was used, or how the client was registered. All of these, along with the current authorization status and the access token itself, appear in one place: the Connection Info panel.